Which cost code has a user given a particular claude.ai conversation? If the organization is on Claude Enterprise and eligible for tagging, and the conversation sits outside any project, the user can attach such key-value labels to it. The Compliance API reports them as pairs of tag key and current value, so a cost code of `CC-4410` appears as `{"cost_code": "CC-4410"}`. You find that mapping in the chat's `tags` object, whether you page through metadata with List chats or fetch a single chat with Get chat messages.